**Can the Claude apps gateway send telemetry to Google Cloud itself, using Google credentials?**

Yes, with Claude Code v2.1.284 or later on the gateway server. First make Application Default Credentials available on that server, and give the account behind them the roles that Google's Telemetry API needs, such as `roles/telemetry.writer`. Then add a destination in `gateway.yaml` that points at Google's OTLP host and sets `auth`:

```yaml
telemetry:
  forward_to:
    - url: https://telemetry.googleapis.com
      auth: { google: {} }
```

The gateway then authenticates its exports with those Google Cloud credentials. Finish by setting `cloud.region`, `service.instance.id`, and `gcp.project_id` under `telemetry.resource_attributes`, since Google requires a location and an instance for metrics.